QuickDesign's MCP server authenticates users with an OAuth 2.1 flow that walks them through QuickDesign login and consent. The claude.ai custom connector discovers this authentication automatically through an endpoint that QuickDesign serves:

```
/.well-known/oauth-authorization-server
```

Because of that auto-discovery, the user leaves the connector's authentication setting on its default, OAuth, when adding the server in claude.ai.